A developer who already works in Claude Code, claude.ai or any MCP client can develop a Base44 app remotely from that coding agent by connecting it to the Base44 sandbox. For cloud agents, the connection runs over MCP, the Model Context Protocol. The Base44 plugin for Claude covers this way of working in its `base44-remote-dev` skill.